An access token from `gcloud auth application-default print-access-token` is what authorizes a request for an organization's Workspaces on Google Cloud (Anthropic managed). The shell substitutes that token into the `Authorization` header, while `ANTHROPIC_GOOGLE_CLOUD_PROJECT` fills in the project segment of the URL:

```bash
curl https://claude.googleapis.com/v1/projects/$ANTHROPIC_GOOGLE_CLOUD_PROJECT/locations/global/claudeOrganization/invoke/v1/organizations/workspaces \
    -H 'anthropic-version: 2026-10-21' \
    -H "Authorization: Bearer $(gcloud auth application-default print-access-token)"
```

That command is the Google Cloud version of the Claude API's List Workspaces call.